**Blast Radius: a safety net, not a permission system**

Blast Radius is a Claude Code mod that holds a risky Bash call and shows what it would change. Its README describes the limits plainly: "This is a safety net, not a permission system." The mod holds a call but doesn't sandbox it, so after the user presses Proceed the command runs as written. For a hard block, the README points to permission rules.